**Q: Our tokens rotate, and one connection attempt got rejected mid-rotation. Is Claude Code now stuck with the stale value from my MCP server's `headersHelper`?**

No, every connection attempt makes Claude Code run the `headersHelper` command again. A rejection with a temporary cause, like a race with token rotation, can therefore clear on the next try, because the helper gets the chance to produce a fresh credential. If the problem is in the helper itself or in the place it gets credentials from, fix that first. Then open `/mcp`, select the server, and choose **Reconnect**. This applies to the error `Server rejected the Authorization header minted by the configured headersHelper`, which follows an HTTP 401 or 403 from the server.